Custom connectors let an organization build its own Claude integration for proprietary or specialized tools. One path is to develop and deploy a Remote MCP server, where MCP is the Model Context Protocol, and use it as a connector. A second path is MCPB, the tooling for building installable desktop extensions. Both stand in contrast to Claude's pre-built connectors, which are ready-to-use integrations with popular enterprise tools.